Between 5 and 10 past incidents form the test set when a team grades its playbooks with Anthropic's On-Call Kit. None of them may be incidents the playbooks were mined from, all must be fully resolved, and they must be recent enough that their systems are still around. The results file names each one and links to it. These incidents are called holdouts, and choosing them is step one of the kit's replay protocol in `eval/replay.md`.